**My understanding is that running Claude Security's pull request review on a public repo could end up exposing a real bug. Is that accurate?**

Yes, that matches Anthropic's warning. For the Claude Security plugin for Claude Code, whose pull request review was announced in beta on Nov 24, 2026, Anthropic says that in a public repository the results can disclose a live vulnerability.

The review runs in GitHub Actions through the plugin's GitHub Action, and the warning concerns the results that the review produces. It comes alongside a separate caution from Anthropic, which is to use pull request review only in a repository where you trust everyone who can push.